Pre-3.0.0 releases of a Claude Enterprise MCP tunnel come with a rule about order: get the fingerprint first, and only then revoke a certificate. On these releases you request the fingerprint of the certificate authority (CA) from your Anthropic account team. No certificate should be revoked while that request is still open, since a revoked CA makes requests fail immediately on any install that still uses it.